An architecture practice makes everyone choose an office label when creating a Claude project. A developer's cleanup script strips outdated labels, and afterward several projects have no office at all. She assumed that a mandatory label would be protected from removal.

That protection applies only to people. In claude.ai, someone can change the value of a tag key that the organization requires on newly created projects, but can't remove it. An Admin API key with the project tag scopes is not held to this rule and can remove that value through project tags in the Claude Admin API (beta, header `ce-project-tags-2026-10-09`).

The API also doesn't say which tag keys are required, so the script can't detect them from a response. She can ask an organization owner, who makes keys required on the claude.ai tags page, and keep her own list of keys that the script must skip when removing tags.